**The pulse day record: history for a process with no memory**

The claude-for-manufacturing plugin, in the GitHub repository anthropics/claude-plugins-official, passes data between its skills through handoff contracts, files that define the shape one skill emits and another consumes. One of them, `shared/contracts/pulse-day-record.md`, defines the pulse day record. It is contract version 1 and belongs to chain 3, the morning plant pulse. Step 3 of the `morning-plant-pulse` skill emits the record. The trend panel and the week-over-week movers of the Operations Command Center dashboard consume it, and the next pulse run reads it back.

The record answers a specific problem. The pulse used to compare its results against "the prior report," but that was a page it had no way to read back, because a scheduled run starts in a fresh session and remembers nothing. The day record supplies the missing history. It lives in the dashboard's own database as one row per site per production day. The run that computed the figures writes the row, and every later run reads it to draw the trend.

Responsibility for the contents sits entirely with the producer. Every field is written at emit time, taken from the report the producer has just computed, and no reader adds anything to the record afterward.

Each row is addressed by a required `record_key` of the form `<site>_<YYYY-MM-DD>`, for example `Fairview_2026-08-31`. That string is the `ArtifactData` document key in `pulse_days`. When the pulse is re-run for the same day, the new record overwrites the earlier one under that key.